**From a join query back to its question**

Department names live in the `departments` table while names and salaries live in `employees`, so listing one department's pay takes a join:

```sql
SELECT e.name, e.salary FROM employees e JOIN departments d ON e.department_id = d.id WHERE d.name = 'Marketing';
```

Claude wrote this query when asked "What are the names and salaries of employees in the Marketing department?" Run against the SQLite test database, it returned 20 rows. The prompt came from `generate_prompt_with_examples`, the few-shot prompt function in the Claude Cookbook's Text to SQL guide of September 23, 2024, whose Python code uses the model `claude-sonnet-5-5`.